**Architecture decision record: refusal fallback for a C# library with two deployments**

*Context.* The library wraps the Anthropic C# SDK and calls `claude-opus-5-6`. Deployment A uses the Claude API. Deployment B uses a platform other than the Claude API or Claude Models on Google Cloud (Anthropic managed). Both want declined requests passed to a second model, which is called a refusal fallback.

*Decision for deployment A.* Use the server-side beta feature on the beta messages call:

```csharp
Fallbacks = new Default(),
Betas = ["server-side-fallback-2026-07-01"],
```

The same two lines serve `claude-opus-5-6`, `claude-opus-5-5`, `claude-opus-5`, `claude-fable-5-2`, `claude-fable-5-1`, `claude-sonnet-5-6` and `claude-sonnet-5-5`, so a switch among those seven models leaves them unchanged. `new Default()` maps to the API's `"default"` form.

*Decision for deployment B.* Server-side fallback is documented only for the two platforms named above. Deployment B therefore registers `BetaRefusalFallbackHandler` (namespace `Anthropic.Helpers`) in the `Handlers` of its platform's client, shown here on `AnthropicClient`:

```csharp
var client = new AnthropicClient {
    Handlers = [new BetaRefusalFallbackHandler { Fallbacks = [new("claude-opus-4-8")] }]
};
var fallbackState = BetaFallbackState.Create();
using (fallbackState.Use()) { /* this conversation's requests */ }
```

*Consequences.*

- Deployment A gets partial coverage. When the declined category has a recommended fallback, that model re-serves the request inside the same call. For the remaining categories, the refusal stands.
- Deployment B needs per-conversation state. `BetaFallbackState.Create()` produces it, and `using (fallbackState.Use())` brings it into scope.
- Deployment B cannot rely on the handler for a `claude-sonnet-5-5` request that sends `between_tools`, which must be reviewed before that model is adopted there.